An application that runs `export PATH=$PATH:/new/path && echo $PATH` for Claude needs the same shell to be alive on the next turn if the new path is to remain in effect. Maintaining that shell is the application's job, since the state sits on the client side. The echoed path also does not reach Claude as it prints: it arrives with the `tool_result` block in the following request. Both behaviors are limitations of the Claude API's bash tool.